**`allowed_tools` and `disallowed_tools` in the vulnerability find agent**

`allowed_tools` and `disallowed_tools` are `ClaudeAgentOptions` fields in the Python Claude Agent SDK, and the Claude Cookbook vulnerability detection agent uses them to keep its find agent read-only. The find agent is the step that searches C source for memory-safety bugs.

```python
ClaudeAgentOptions(
    allowed_tools=["Read", "Grep", "Glob"],
    disallowed_tools=["Bash"],
)
```

The first list holds Claude Code's built-in file tools `Read`, `Grep` and `Glob`, and the second holds `Bash`. With `Bash`, `Write` and `Edit` withheld, the agent inspects the target code and stays read-only.